**Q: Where do I see which MCP clients support client credentials auth?**

Check the MCP client matrix. It shows the current implementation status across Model Context Protocol (MCP) clients, including for the OAuth Client Credentials extension (`io.modelcontextprotocol/oauth-client-credentials`). That extension brings the OAuth 2.0 client credentials flow to MCP, so background services, CI/CD pipelines, server-to-server integrations and daemon processes can reach an MCP server with no interactive login. The matrix is worth consulting because clients differ in whether they support the extension. Keep in mind that support does not mean the feature is turned on: MCP extensions are opt-in and never active by default.